A session that is working normally and a session that is retrying both report `running` on a self-hosted Claude Managed Agents server. Monitoring code that filters for `rescheduling` therefore comes back empty even while retries are under way. To tell the two apart, watch the events. A retry arrives as a `session.error` event with the type `retrying` in its `retry_status` field (Java and PHP: `retryStatus`; C# and Go: `RetryStatus`).